A `tool_use` block from the Claude API's browser toolset (`browser_toolset_20260801`) carries the marker `"toolset_name": "browser"`. Its `name` is the member tool Claude is invoking, a member tool being one action in the toolset, such as `navigate`, `read_page`, `left_click`, `type` or `screenshot`. Its `input` holds the parameters of that member and nothing else. For a screenshot call, the two identifying fields are:

```json
{"name": "screenshot", "toolset_name": "browser"}
```